**Choosing a client type for Sign in with Claude (beta)**

Signing in with Claude lets people use their Claude account to sign in to your product through an OAuth app that you create in the Claude Console. It is a Beta Service, so its endpoints, parameters, and behavior can change. The first design decision is the client type, and it turns on one question: does your app have a back end, meaning a server that you run?

*If you run a server,* choose a confidential client. Your back end proves the app's identity in one of two ways: with a client secret that you create in the Console, or with a signed JWT called a client assertion (`private_key_jwt`). A confidential client is also the only type that can add Linked billing.

*If the app runs only in a browser,* the Console's labels can mislead you, because browsers appear there under **Public client**. The token endpoint doesn't support CORS, so the correct route is to add a back end and choose a confidential client.

*If the app is a desktop, mobile, or CLI program without a back end,* choose a public client. It sends no credential, so there is no client authentication to configure.

| Your app | Client type | Credential |
|---|---|---|
| Has a back end | Confidential | Client secret or client assertion |
| Browser only | Confidential, after adding a back end | Client secret or client assertion |
| Desktop, mobile, or CLI with no back end | Public | None |

You record the decision in the **Authentication mode** field of the form that creates the app. The choice also changes how that form ends: a confidential client continues with **Continue** and **Skip for now**, while a public client finishes with **Create**.